**A minimal FileChanged setup**

*Could someone show me the config for running a script whenever one file changes in Claude Code? Also, how does the script learn which file it was?*

Define a FileChanged hook group whose `matcher` is the filename to watch in the working directory. This one runs a script after any change to `data.csv` on disk:

```json
{
  "hooks": {
    "FileChanged": [
      {
        "matcher": "data.csv",
        "hooks": [
          {
            "type": "command",
            "command": "/path/to/normalize-line-endings.sh"
          }
        ]
      }
    ]
  }
}
```

Save the script at that path and make it executable. Claude Code sends JSON on stdin, and the `file_path` field holds the changed file's absolute path:

```bash
FILE=$(jq -r .file_path)
```

If the script rewrites the watched file, guard the rewrite with an exact check, or the hook loops forever.